**My script calls the Claude API invite list and only ever gets 20 records back, though I know we've sent far more. I assumed it returned everything in one go. Is something broken?**

Nothing is broken. List Invites (`GET /v1/organizations/invites`, in the beta organization API) is paginated, and its `limit` query parameter, the number of invites per page, defaults to `20`. You can set it anywhere from `1` to `1000`:

```bash
curl "https://api.anthropic.com/v1/organizations/invites?limit=1000" \
    -H 'anthropic-version: 2026-10-21' \
    -H "Authorization: Bearer $ANTHROPIC_API_KEY"
```

Because `1000` is the maximum, an organization with more invites than that still needs several requests. Check `has_more` in each response to know whether another page exists.